A transcript in Claude Managed Agents (beta, on the Claude API and Claude Platform on AWS) stays stored until you delete it. The resource behind this behavior is the session, which Managed Agents treats as stateful. Transcript persistence is stated alongside the feature's zero data retention (ZDR) status: Managed Agents is not ZDR eligible, apart from self-hosted Managed Agents under Legacy ZDR.